**Puzzle: four bugs in a Claude tool result handler**

The Python fragment below uses the Anthropic SDK. `response` is a Messages API reply from `claude-opus-5-6` in which Claude called the `create_calendar_event` tool, and `prompt` is the user's original text. The fragment is supposed to build the `messages` list that hands the tool's output back to Claude. Find four mistakes before reading on.

```python
call = response.content[0]
result = {"event_id": "evt_123", "status": "created"}

messages = [
    {"role": "user", "content": prompt},
    {
        "role": "assistant",
        "content": [
            {"type": "tool_result", "tool_use_id": call.name, "content": json.dumps(result)}
        ],
    },
]
```

**Solutions**

1. *Index zero.* A response might place text blocks ahead of the `tool_use` block, so the code should scan `content` for the block type.
2. *The wrong field.* A `tool_use` block has a name, a unique `id` and a structured `input`. The `tool_use_id` of the result must match the `id`, and the fragment copies the name.
3. *The wrong role.* A `tool_result` block belongs in a `user` message, even though the program produced it.
4. *The missing turn.* Claude's previous response, the one containing the call, goes before the result so that Claude has the full history.

**Corrected version**

```python
call = next(block for block in response.content if block.type == "tool_use")
result = {"event_id": "evt_123", "status": "created"}

messages = [
    {"role": "user", "content": prompt},
    {"role": "assistant", "content": response.content},
    {
        "role": "user",
        "content": [
            {"type": "tool_result", "tool_use_id": call.id, "content": json.dumps(result)}
        ],
    },
]
```

The repaired list has three entries ordered user, assistant, user. Once the follow-up response arrives, filtering its `content` on `block.type == "text"` retrieves the final answer.